**Blocking Claude Desktop's tools when the session runs elsewhere**

Rules that keep Claude away from the tools Claude Desktop adds to Code tab sessions have to sit in managed settings that reach the session. When a developer connects to a remote host, that means the managed settings in force on the remote machine, which is the instruction for SSH sessions. When the session runs in WSL, the step is different: extend your managed settings to WSL. In both cases the mechanism is a permission deny rule for each of Desktop's MCP servers.